A portfolio manager at a small fund is about to rely on an AI-written preview of a holding's next quarterly results. She wants to know whether it looks beyond the company's own numbers.

It does, in Phase 4 of the `earnings-preview-single` skill, part of the partner-built S&P Global plugin in Anthropic's anthropics/financial-services GitHub repository. The skill produces a 4-5 page HTML earnings preview for one company. Phase 4 is titled "News, Estimates & Sector Intelligence" and tells Claude to run five queries with `search`, the tool of the Kensho Grounding MCP. The five cover earnings estimates, analyst ratings, risks, recent news and sector outlook. The instruction is explicit: "Do NOT skip any." Generic web search is barred throughout the skill, so Kensho Grounding is where this outside context comes from. The plugin's README still tells users to verify LLM-generated outputs for correctness.